**What Claude Sonnet 5 is good at, and what it inherits**

Claude Sonnet 5, a model available through the Claude API, stands out in two areas: coding and agentic tasks. It also performs well out of the box when given prompts that were written for Claude Sonnet 4.6. An existing prompt set is therefore a workable starting point. Tuning is still sometimes needed, and the behaviors that most often call for it include response length, effort level and thinking.